**How does the cookbook's compaction prompt keep things like file paths and my corrections from getting dropped in the summary?**

It asks for analysis first. The session memory prompt in the Claude Cookbook's "Session memory compaction" recipe (January 2026, using `claude-sonnet-4-6`) tells Claude to examine the transcript inside `<think>...</think>` tags before writing the summary. That analysis answers six questions: what the user originally asked for, in exact phrasing; which actions succeeded, which failed and why; whether the user corrected or redirected the assistant; what was being worked on at the end; which tasks are incomplete or pending; and which specifics, such as IDs, paths, values and names, must survive compression.